Literature review, single-cell analysis, sequencing pipelines, drug discovery research and clinical trial design all appear as common workflows for a single Claude plugin. They range from reading published work, through analyzing data, to planning a trial. The plugin whose marketplace listing names these five uses is Bio Research, a package aimed at life science researchers.